A denial under the `auto` tool permission policy stays local to the subagent in a Claude Managed Agents multiagent session (beta). Requests that need the client, such as a call paused for approval, are cross-posted (copied) to the primary thread. A call that the server denies is not. Its event and its error tool result show up only on the subagent's own thread stream, and the subagent carries on running after the denial.